**Q: Scheduling a Zoom meeting on behalf of a particular user: I only have their email on hand, so I need to look up their user ID first, correct?**

A: Not according to the Zoom plugin for Claude in Anthropic's knowledge-work-plugins repository. Step 3 of its "User and Meeting Creation Chain" use case creates the meeting with `POST https://api.zoom.us/v2/users/{userId}/meetings`, and it documents `userId` as either a user ID or an email, so the email can go in the path. The request carries an `Authorization: Bearer` header with the OAuth access token and a `Content-Type: application/json` header. Its JSON body contains `topic`, `type`, `start_time`, `duration`, `timezone`, `agenda` and `settings`.